**What a killed or early-exiting Claude Code session leaves on disk**

Killing a Claude Code session can leave a stray file in the place where it was working, and so can exiting before a sandboxed command has finished. This applies on Linux and WSL2 with sandboxing and filesystem isolation turned on. The leftover is an empty, read-only placeholder at a path the sandbox refuses writes to. Claude Code calls it a sandbox mask file, and it lists such leftovers in `/status` and `claude doctor`.